PDF form filling is part of file creation, the feature that lets Claude create and edit files directly in the Claude app. A user asks Claude to fill in a PDF form with their information, and Claude does the work of completing it. There is one thing the user has to provide: context on how to answer. Given that guidance, Claude enters the information into the form.